**Why the insistence on one cause per diff? Feels like ceremony when I already know what's invalidating my thinking blocks.**

It buys two things. First, a revert is clean: if one change has to come out, say because it moved your quality eval, the other fixes stay in place. Second, the measured effect can be attributed to that one change.

Suppose your Claude API harness on Claude Mythos 5.2 loses preserved thinking both because it re-renders `system` and because it trims old tool results. With separate diffs, you see which attribution line in the `prefix_diff.py` output (one line per history edit) each change cleared, and an eval shift points to a single change. A combined diff leaves you unable to say which half caused the result.